Whether an organization can rename RBAC Groups through the Claude API depends first on what kind of organization it is: only Claude Enterprise organizations qualify. The condition is not specific to renaming. It holds for the whole RBAC Groups API, and the beta Update RBAC Group endpoint (`POST /v1/organizations/rbac_groups/{rbac_group_id}`) falls under it because it belongs to that API.